After trying an exercise in the road trip planner quickstart, a coding bootcamp student sees the parks service refusing every call and wants to know what she broke. She had turned header injection off for the National Park Service credential in the Managed Agents vault.

The sandbox holds only a placeholder, and a credential's `injection_location` says where the real key may replace it. With header injection off, nothing substitutes the placeholder, the next call carries it literally, and NPS, which accepts its key only in a header, answers with a 4xx. Restoring the documented location heals it, where `$vault` and `$nps` hold the vault and credential IDs:

```bash
ant beta:vaults:credentials update \
  --vault-id "$vault" \
  --credential-id "$nps" \
  --auth '{type: environment_variable, injection_location: {header: true, body: false}}'
```

The same flip works on the `WINDY_API_KEY` credential with the two booleans inverted, because Windy documents only body auth.